**Design note: a deep-research agent on the Claude Messages API**

**Goal.** Build a Python agent that answers questions needing many rounds of searching and reading, following the Claude Cookbook's agentic search harness. The harness needs Python 3.11+, `anthropic >= 0.111.0`, and an API key with access to the `web_search`, `web_fetch` and `code_execution` server tools. The Cookbook runs it with `claude-sonnet-5-5`.

**Decision 1: tools are invoked from code.** A research question can involve 50+ page fetches, enough to flood the context window. The agent therefore uses programmatic tool calling: Claude writes and executes code in the code-execution sandbox, and that code calls `web_search` and `web_fetch`.

**Decision 2: the amount of work is set explicitly.** Two controls, `effort` and `task_budget`, tell Claude how hard to work. A third, `adaptive` thinking, tells it how to think. The agent sets all three, as the Cookbook harness does.

**Decision 3: model cards are the baseline.** Anthropic's per-model Claude model cards give the published agentic-search scores. They also document the configuration under which each benchmark number was produced. Any comparison between this agent's results and a published score should check its settings against the card for the same model.

**Alternative: a team of agents.** This design is a single-agent loop. The Async Multi-Agent Orchestration cookbook demonstrates how an N-agent team can beat the accuracy of that single-agent loop while also lowering latency. It is the variant to try if one agent proves too slow or not accurate enough for the task.